No litigation posture should be silently assumed if the user's practice profile (the `CLAUDE.md` file of the litigation-legal plugin in Anthropic's claude-for-legal repository) hasn't set it. The profile's `## Side` value decides the approach. With `varies by matter`, the role question is asked cold, with nothing filled in. With `plaintiff`, `defense` or a "both — default X" variant, the default is pre-filled as the role and then confirmed with the user. These instructions to Claude come from the `/matter-intake` skill.